The Egnyte MCP server in the Claude marketplace includes tools for asking questions, producing summaries and working with agents. They are `ask_document`, `summarize_document`, `ask_ai_assistant`, `ask_agent`, `get_agent_ask_status` and `list_agents`. All six appear among the 24 tools that the listing names for the server, which lets AI agents work with content in an Egnyte domain.